Sellers on an online auction site are waiting for the listing assistant to return. The database restore is done, and workers and sandboxes are running. The developer wonders whether to reopen the seller app, whether uploaded photos survived, and what became of everything written since the backup.

A self-hosted Claude Managed Agents restore ends with a test: start a session with an agent that isn't paused. If it can run a command, the applications can start again.

The site uses the Files API, so the developer lists the files whose contents are gone, running the command as the documentation in the new archive shows:

```
cma-server files audit
```

What clients wrote after the backup is still in the database whose name ends in `_upgraded`, which can be dropped once that data isn't needed. Creators of paused scheduled deployments are asked to unpause the ones they still want.